**Our Claude Platform on AWS workspace is in a US region, so inference from Claude Desktop already stays in the US. Anything else to do?**

There is, because the region doesn't control that. On Claude Platform on AWS, the workspace's AWS region sets only the address that Claude Desktop on third-party (3P) calls, not the place where inference runs. The setting that matters is the workspace's default inference geography. To keep inference in the United States, set the default inference geography to `us` and allow only `us`. Both steps are needed, and this approach applies to Claude 4.6 and later models.